Automated extraction of key metadata is one use of Claude on legal documents. Claude can extract important details and categorize them, including the parties involved, dates, contract terms, and specific clauses. The result helps organize information so that large document sets are easier to search, analyze, and manage. Contract management, compliance checks, and searchable databases of legal information are the uses it especially suits.